# Decision guide: defining a tool for direct or programmatic use

On the Claude API, a tool can be called directly by the model or programmatically, from Python code that Claude runs in a code execution container. Programmatic calling needs code execution version `code_execution_20260120` or later and a supported model such as Claude Opus 5.6 (`claude-opus-5-6`). Claude Haiku 4.5 accepts those tool versions but does not support the feature. Four questions settle a tool definition.

**Which caller fits the tool?** The `allowed_callers` field names the contexts that can call it.

- For traditional calls from the model, set `["direct"]` or leave the field out, since that is the default.
- For results that should be filtered or aggregated, or for calls made in a loop, set `["code_execution_20260120"]`, which guides Claude to call the tool only from code execution.

**Should both be enabled?** `["direct", "code_execution_20260120"]` lets Claude take either route. Prefer a single value per tool, because one caller gives Claude clearer direction on how to use it.

**Which version string goes in the list?** Either `"code_execution_20260120"` or `"code_execution_20260521"` works. The two are interchangeable here: a request on either code execution version satisfies a tool listing either caller.

**How much should the description say?** For a tool called from code, spell out the output format. When a description says the tool returns JSON, Claude Opus 5.6 attempts to deserialize and process the result in code, and more schema detail improves that handling. Compare:

- "Execute a SQL query against the database"
- "Execute a SQL query against the sales database. Returns a list of rows as JSON objects."

The second wording tells Claude that the returned string can be parsed as JSON rows.